Over 80% of the way to a finished document is what a dedicated skill delivers for document types created repeatedly, by the estimate of one HubSpot technologist. He feeds in Slack messages, existing documents and Asana tasks, and considers one step the most useful: before any drafting, Claude lists its assumptions and asks whatever questions it needs answered. This is how Oscar Estrada, Senior AI Creative Technologist, described building docs in Claude Cowork.